The expensive corner of a Claude model × effort grid is the top tier at high effort, and a cost walk (the search for a cheaper configuration that still meets the quality floor) never fires it by construction. A migration that passes early therefore ends without learning what that corner would have bought. Since the number is usually wanted once, it comes from one declared quality-reference cell, which runs outside the walk.